**To keep things simple, I was going to sign the Zoom session token in the browser. That's fine with the UI Toolkit, isn't it?**

It isn't. Signing the token needs the Video SDK Secret, and the Zoom plugin's pre-built video UI guide says never to expose that secret in frontend code. The guide gives five security best practices for apps using the Zoom Video SDK UI Toolkit. Besides keeping the secret out of the frontend, always generate the JWT (the signed session token) on the server using the secret. Set an appropriate expiration on the JWT, with 1-2 hours being typical. Validate the user's identity before generating a token. Finally, use HTTPS for production deployments.